A 25,000-token prompt for `claude-opus-5-6` has an estimated input cost of $0.1000 on the Claude API: 25,000 times 0.000004, the per-token form of $4 per 1M input tokens. The same multiplication works for any model once that model's input price replaces the constant. In TypeScript, the token figure comes from the `input_tokens` field that `client.messages.countTokens` returns before the request is sent.

```typescript
const countResponse = await client.messages.countTokens({
  model: "claude-opus-5-6",
  system: system,
  messages: messages,
});
const estimatedInputCost = countResponse.input_tokens * 0.000004;
console.log(estimatedInputCost.toFixed(4)); // "0.1000" for 25,000 tokens
```